# Questions and Answers: Deals in the crm-autopilot Lightweight CRM

The "lightweight CRM" is the small customer relationship management system that the crm-autopilot skill, part of Anthropic's Small Business plugin, has Claude build for owners who have none.

**What does a deal record contain?**
The Deals tab holds Deal, Company, Contact, Value, Stage, Next step, Next step date, Last activity, Source and Notes. Deal is a short name the owner recognizes, Source records how they found the business, and Last activity is auto-updated.

**Which column matters most?**
Next step. The skill calls it the single most important column.

**How many stages are there?**
Four: New, Quoted, Won and Lost. The skill rejects eight because owners without a CRM need to know what to do next rather than have a pipeline taxonomy, and more stages put more records in the wrong one.

**How does an owner see which deals need attention?**
Through the Queue tab, which the skill says is the one the owner actually opens. It is a filtered view rather than separate data, and it lists every open deal lacking a next step or carrying a next-step date that has already passed.

**May Claude move a deal to Won by itself?**
No. The skill tells Claude to propose field changes and never to write stage or value without approval.

**What else does upkeep involve?**
Maintenance is identical to the skill's HubSpot path, with the same modes, approval gates and rules. Claude logs activity from email, calendar and transcripts, updates Last contact and Last activity automatically, drafts follow-ups on quiet deals and keeps the queue current.